**Q: Does Anthropic's financial-services repo have anything for finding private equity targets, or is it all modeling?**

It has a command for that. The private-equity vertical plugin in Anthropic's GitHub repository anthropics/financial-services includes the `/source` slash command, which is for sourcing deals. The command is defined in `plugins/vertical-plugins/private-equity/commands/source.md`, and its description reads:

```
description: Source deals — discover companies and draft founder outreach
```

A vertical plugin in that repository is a bundle of skills, slash commands and data connectors for one area of financial services. The repository's README warns that nothing in it is investment, legal, tax or accounting advice, and that its agents draft work product for review by a qualified professional.